**Context is filling up on long Claude sessions. I'd like to cut old turns myself and keep the recent turns' thinking usable. Possible?**

Only under the `compact-2026-09-04` beta. On the Claude API, `thinking` blocks in turns you retain after client-side truncation or keep-tail compaction verify only behind an on-demand compaction block, which that beta provides. A sliding window must then summarize the old turns instead of merely dropping them.

If the beta isn't an option, you can avoid the preserved-thinking break in three other ways. Use server-side compaction, use context editing, or use simple compaction, in which you send a summary plus the new turn and replay nothing older than the summary.